**Built-in components in `merchant_agent/enrichment.py`**

`merchant_agent/enrichment.py` contains the built-in components of the reference merchant agent in Anthropic's anthropics/commerce-agents repository. There are four of them:

```
present_metrics
present_digest
present_change_preview
present_suggestions
```

`present_metrics` builds a card from figures that tools returned, and `present_change_preview` shows the preview card for a staged change, meaning a proposed write that leaves live state untouched until it is applied. In the repository the module sits under `merchant-agent/core/merchant_agent/`.